`isError: true` inside a `CallToolResult` is how Model Context Protocol (MCP) version 2026-07-28 expects a server to report errors that originate from a tool invoked with `tools/call`. Such errors SHOULD go in the result object and not in an MCP protocol-level error response. The reason is visibility: otherwise the LLM would not be able to see that an error occurred and self-correct.

```json
{
  "resultType": "complete",
  "content": [
    {
      "type": "text",
      "text": "Invalid departure date: must be in the future. Current date is 08/08/2025."
    }
  ],
  "isError": true
}
```